A game studio lets staff ask Claude about build results stored on internal servers. The engineer preparing a move to newer software writes a checklist of container images to verify. Working from the old deployment, she lists only a proxy image and wonders whether something is missing.

For the new install, something is. Her old deployment is the research preview of MCP tunnels in Claude Enterprise, on Helm chart 2, and that chart has no tunnel client image. Its proxy image is `mcp-proxy`. The current release ships two images: `tunnel-gateway`, which is the proxy, and `tunnel-client`.

Her checklist should therefore cover the Helm chart, `tunnel-gateway` and `tunnel-client`, all signed by Anthropic's release workflow. She takes the chart version and the three digests, each starting with `sha256:`, from the MCP tunnel releases page. The registry is the wrong place to get them, because older signed releases also pass the signature check.